**Cloud environment sessions: what is private, what is shared**

Cloud environment sessions in Claude Managed Agents (beta) each receive their own isolated Linux container, the sandbox where `bash` and the file tools run. Filesystem state is not shared from one session to another. A memory store follows a different rule: when several sessions attach the same memory store, they share it.